Every Monday, a podcast producer writes briefing notes for her host. This week the notes need two things about President Trump's standing with the public: where the numbers are now, and which way they have been moving.

According to its listing in the Claude marketplace, The Economist - Graphs plugin handles the first request by returning the latest figures from The Economist's Trump tracker. The second comes with a condition. The listing says the tool analyses trends "where time-series data are available", meaning where the same measure has been recorded at several points over time.

In practice, the producer can ask Claude, with the plugin added, for the current figure and for its trend. She should expect trend analysis only for measures that have time-series data behind them, because the listing does not promise it in other cases.